The `provider_config` of an `anthropic_external_key`, which is the Anthropic Terraform provider's encryption key resource, can't be changed once any workspace uses that key. One workspace is enough to lock it. Editing `provider_config` is therefore not a way to move a workspace to another key, and neither is swapping the attachment, since an attached key can't be detached or replaced. To use a different encryption key, create a new workspace with that key.